Comments attached to an accepted risk on the Security posture page in claude.ai go by a special name when the control is automatic or information-only. They are not reserved for Owners: a member holding **Can view** or **Can manage** through a custom role reads every one that an Owner is shown, since role does not alter which comments the page displays. The page's word for these comments is "reasons".